**My template engine leaves blank lines around the text. Will Claude Tag tidy those up when I push new Bundle instructions?**

It won't trim anything. When you send text in the `instructions` field (`Instructions` in C# and Go) of an Update Bundle request, the Claude Tag API replaces the stored instructions with that text as sent, so leading and trailing white space stays. Strip it yourself if you don't want it.

```json
{
  "instructions": "Summarize open pull requests before suggesting changes."
}
```

If you leave `instructions` out of the request, the Bundle's current instructions don't change. Also expect sessions that are already running to keep the instructions they started with. The Claude Tag API is a beta feature, and only Claude Enterprise organizations can use it.